Capital letters, spaces or a dot in a model string signal that a readable name has been used where the Claude API needs an ID. Incorrect IDs produce API errors, so the value should be copied from the exact listed IDs and never guessed or pieced together. For current models, the string to send has lowercase letters and hyphens and is called the alias. Claude Opus 5.5, for instance, is sent as `claude-opus-5-5`.